**What comes back after I update a Claude project's tags? Just an empty OK?**

You get a body. A successful call to Update Project Tags in the Claude Admin API (`POST /v1/organizations/apps/projects/{claude_project_id}/tags`) returns HTTP 200 with a `BetaProjectTags` object, which represents the project's tags:

```json
{
  "claude_project_id": "claude_project_id",
  "tags": {
    "foo": "string"
  },
  "type": "project_tags"
}
```

The object identifies the project in `claude_project_id`, holds the key and value pairs in `tags`, and has the `type` value `project_tags`. The API is in beta for eligible Claude Enterprise organizations.